# Access request review: credentials for an internal "extensions console"

**Request.** A platform team is building a console for its Claude Enterprise organization. It asked for one Compliance Access Key with `read:compliance_org_data` to power four screens. The reviewer's findings follow.

**Screen 1, plugin browser: granted as asked.** Plugins and plugin marketplaces belong to the Admin API's Plugins API and are outside the Compliance API, but this key can call the read endpoints while the Compliance API is on. It can list and retrieve plugins and marketplaces, list and retrieve versions, download a version's files, and list a plugin's installation settings and shares. Plan refresh frequency against the Admin API's rate limits, because those are the limits the calls count toward.

**Screen 2, plugin editor: needs a different key.** Creating, changing and deleting plugins require an Enterprise Admin API key with `write:plugins`. The same applies to editing a plugin's installation settings or a marketplace's settings. The requested key can display installation settings and cannot save changes to them.

**Screen 3, connector request queue: split.** Viewing works with `read:compliance_org_data` through the Connectors API, a beta for Claude Enterprise that needs the header `anthropic-beta: ce-connectors-2026-09-16` and isn't offered to organizations with HIPAA readiness enabled. The approve, deny, block and unblock buttons need an Enterprise Admin API key holding the write scope for connector requests. The Activity Feed will attribute each such write to that key as an `api_actor` in the key's organization, and a click that changes nothing will not be recorded.

**Screen 4, recent activity: missing scope.** Reading the Activity Feed takes `read:compliance_activities` or `read:org_audit`, and the request lists neither.

**Outcome.** Resubmit with a feed-reading scope added, plus an Enterprise Admin API key for the writes on screens 2 and 3.